Papers with Code is a plugin listed in the Claude marketplace, at claude.com/marketplace/plugins/papers-with-code. It works through the public Papers with Code catalog. With it, users can search for and read AI/ML (artificial intelligence and machine learning) papers, find related work and paper lineage, and inspect benchmark leaderboards. The plugin also supports browsing the catalog by tasks, methods, conferences and organizations.